An operations analyst, Chidi, has been asked whether her sales team could add, change and find company entries from Claude, or merely read them. The team stores its contacts and companies in Attio, a CRM (customer relationship management system), and she needs specific names for her write-up.

The Attio listing in the Claude marketplace names the tools in the Attio integration for Claude. Seven of them concern CRM records and attributes:

- create-record
- update-record
- upsert-record
- get-records-by-ids
- list-records
- search-records
- list-attribute-definitions

The list answers her question, since it holds tools for writing to records (create-record, update-record, upsert-record) as well as tools for finding them (get-records-by-ids, list-records, search-records). The seventh, list-attribute-definitions, concerns attributes. This fits the listing's summary: "Search, manage, and update your Attio CRM from Claude". The integration is added with the listing's "Add to Claude" button.